# How to keep /workspace across a suspend on the cma-dispatcher direct path

On the direct path (`-claim-mode direct`), `cma-dispatcher` creates each CMA session's Kubernetes Agent Sandbox straight from a SandboxTemplate. A suspend deletes the pod, so the backing of `/workspace` decides whether files remain.

1. **Do not rely on `volumeClaimTemplates` in the template.** The dispatcher copies none, at `v1alpha1` or `v1beta1`. The GKE add-on's `v1alpha1` SandboxTemplate schema does not store them.

2. **Let the dispatcher write the claim.** With no `workspace` volume in the template, it adds a `workspace` claim to every Sandbox. `-workspace-claim-size` sets the size, 10 GiB by default, and `-workspace-storage-class` sets the class, falling back to the cluster default. The controller creates a PVC owned by the Sandbox and binds it to the worker's mount by name.

3. **Confirm the StorageClass exists.** Preflight requires the claim's class, or the cluster default, to be present. `Retain` produces a warning.

4. **If the template defines `workspace`, back it with a persistentVolumeClaim.** The template's volume is kept, and a persistentVolumeClaim source passes preflight. Any other source draws a warning that a suspend discards `/workspace`, and configuring a claim size does not clear it.

5. **Use `-workspace-claim-size 0` only for disposable files.** The mount becomes an explicit emptyDir that dies with the suspended pod. With neither a template volume nor a claim size, preflight warns about exactly that.

The dispatcher-written PVC survives a suspend, is rebound on resume, and is deleted along with the Sandbox.